A customer-managed encryption key (CMEK) on Claude Platform attaches to only two kinds of workspace. The first has **Standard data retention**, which is 30 days. The second uses Enterprise Frontier Safeguards (EFS), a beta form of zero data retention that writes Sealed Safety Data to storage the customer owns. A workspace on legacy zero data retention (Legacy ZDR) is neither kind, so it can't take a key.